The fund-health rules of Anthropic's Claude for Financial Advisors plugin include this instruction: "Never overwrite a saved portfolio an earlier run's figures were read from." Claude is told not to update such a portfolio or write today's holdings into it, and to save a new one instead. The stated reason is that the saved portfolio is the record of what the earlier figures were computed against, including its fund health, the connected platform's finding about those holdings.